**Which Python SDK method maps to the effective spend limits endpoint?**

*I know the REST path for Claude Enterprise but can't find it on the client.*

It lives under the `beta` namespace: `client.beta.organization.spend_limits.effective.list()` calls `GET /v1/organizations/spend_limits/effective` in the Spend Limits API. Put an Enterprise Admin API key with the `read:spend_limits` scope in `ANTHROPIC_API_KEY`.

```python
client = anthropic.Anthropic()

effective_limits = client.beta.organization.spend_limits.effective.list(limit=20)

for effective_limit in effective_limits:
    scope = effective_limit.scope
    if scope.type == "user":
        amount = effective_limit.amount or "unlimited"
        print(f"{scope.user_id}: {effective_limit.period_to_date_spend} of {amount}")
```

The loop keeps user-scoped rows and prints each user ID with spend and limit. A null `amount` on these rows means no cap, hence the `"unlimited"` fallback. `limit=20` is the page size, not the total, because the SDK fetches further pages as you iterate.